# Ask the admin: "Should our Owner just push the save through?"

**Dear admin,**

I clicked **Attest** on the Security posture page in claude.ai and got "This control's attestation has a comment that this page no longer shows for your organization." Reloading changed nothing. I plan to have our Owner try, and to clear the attestation if that fails. Any objections?

**Dear colleague,**

I object to both steps.

Start with what the message means. An attestation, the value saved on a control, can hold a comment. Some organizations cannot save comments because of their data-handling settings. An older comment, saved before the settings applied, remains stored, but the page hides it. Your save was refused to protect that comment.

Handing the save to the Owner has two possible outcomes, and you want neither. The page can refuse again, since this refusal survives a reload and can apply to every member who can attest, Owners included. Or the page may accept the save, which happens in some cases, and saving can then delete the comment without showing it first. The same risk applies if you retry yourself.

Clearing does end this particular refusal, but look at the price. The hidden comment is deleted with no way to undo it, even though you never saw it, and the attestation ends if it is still in effect. Do not carry that result over to the similar message, "This attestation may have a comment that couldn't be loaded." There, clearing might not end the message at all, and it still deletes any comment on the attestation.

Write to your Anthropic account team. The message on your screen asks you to do that before you clear.